**Briefing: What LG CNS's Enterprise Customers Ask For**

**Company.** LG CNS is LG Group's IT services and digital transformation arm. It has approximately 7,000 employees and $4.2 billion in 2025 revenue. Financial institutions, manufacturers and public-sector organizations have had mission-critical systems built and operated by it for more than 35 years.

**Demand.** Three kinds of migration request recur: moving stored procedures of more than 10,000 lines to a modern database, rebuilding Oracle Forms screens in React, and retiring MiPlatform. MiPlatform refers to proprietary UI platforms that dominated Korean enterprise IT two decades ago and have reached end of service. According to Hyosup Bae, Director and Head of Build Center at LG CNS, customers accept that modernization is necessary, yet risks to cost, timeline and quality make it hard to begin.

**Security.** LG CNS accesses Claude through Amazon Bedrock. This lets the team run Claude inside AWS security configurations that customers already maintain. For clients in regulated industries, financial services among them, Bae noted: "The conversation shifts from 'Can we trust this model?' to 'How can we use a technology that is already within our security boundary?'"

**Quality.** Generated code is only part of what these customers expect. They also require security, compliance, testing and uniform quality across thousands of APIs and screens. The Build Center, LG CNS's technology delivery organization, therefore wrapped Claude Code in an engineering orchestration layer, called a harness. The harness connects six activities: legacy analysis, business logic extraction, code generation, testing, verification and quality management.